**`new MyBrowser(backend, {...})` with uploads on (TypeScript SDK)**

`MyBrowser` is your driver class for the browser toolset, which is in beta, and here it implements `file_upload`. Its options object enables that member and confines it:

```typescript
import { BetaNodeFilePolicy } from "@anthropic-ai/sdk/helpers/beta/toolsets/node";

const browser = new MyBrowser(backend, {
  configs: { file_upload: { enabled: true } },
  confirm: makeConfirm(),
  urlPolicy,
  filePolicy: new BetaNodeFilePolicy({
    uploadRoots: ["/task/uploads"],
    downloadDir: "/task/downloads",
    exposeDownloadPaths: false
  })
});
```

`makeConfirm()` is your own function that returns the approval callable; an enabled `file_upload` requires one. `urlPolicy` is your check on `navigate` URLs. The file policy covers a browser only if it shares the SDK process's filesystem.